Organizations with restricted changes are those that can't add or update Bundle credentials through the Claude Tag API (beta, Claude Enterprise only). A Bundle credential is a secret held in a Claude Tag Bundle so that Claude can call an outside service from Slack. The restricted group includes organizations that store data outside the US.